# Worked example: checking a subagent's last message in the Python Agent SDK

A developer using the Python Agent SDK (`claude-agent-sdk`) wants a hook, a callback tied to an event, that objects when a subagent stops without the word "Summary" in its final message. The event is `SubagentStop`, and its input type is `SubagentStopHookInput`.

```python
from claude_agent_sdk import ClaudeAgentOptions, HookMatcher


async def check_summary(input_data, tool_use_id, context):
    print(input_data["agent_type"], input_data["agent_id"],
          input_data["agent_transcript_path"])

    if input_data["stop_hook_active"]:
        return {}

    if "Summary" not in input_data.get("last_assistant_message", ""):
        return {
            "decision": "block",
            "reason": "The last message has no summary",
            "systemMessage": "A subagent stopped without a summary",
        }
    return {}


options = ClaudeAgentOptions(
    hooks={"SubagentStop": [HookMatcher(hooks=[check_summary])]}
)
```

The `print` call indexes three keys directly because they are required: `agent_type`, the unique identifier `agent_id`, and `agent_transcript_path`, the location of the subagent's transcript file. `hook_event_name` (always `"SubagentStop"`) and `stop_hook_active` complete the required fields that this type adds to `BaseHookInput`.

The first branch looks at `stop_hook_active`. A value of `True` means that a stop hook is already the reason the subagent is continuing, and in that case this callback chooses to return nothing further.

The second branch uses `.get()` because `last_assistant_message`, the text the subagent wrote last, is optional. Its return value fills the three optional decision fields of `SyncHookJSONOutput`. `decision` can only be `"block"`, `reason` states why, and `systemMessage` is a warning meant for the user.

Event-specific output is also available under `hookSpecificOutput`. For this event it consists of `hookEventName` set to `"SubagentStop"` and an optional `additionalContext` string.